Campaign timelines in large companies can run to weeks because more than 20 operational steps separate the brief from the launch. Marketers must build the brief, author and design content, run quality assurance, tag assets, move work through chains of stakeholder approval, and coordinate among fragmented tools and agencies. That account of enterprise marketing comes from the case study Anthropic published about Gradial, a startup whose AI agents execute this operational work.